**How to read and change project tags with the Anthropic Python SDK (beta)**

Project tagging in the Anthropic Python SDK lives in the beta namespace `client.beta.organization.apps`. It involves three kinds of object: project tag keys, the values created under a key, and the tags on an individual project. In the code below, `client` is an SDK client and `params` is a dictionary of request parameters.

1. Find the key. `project_tag_keys.list(**params)` sends GET /v1/organizations/apps/project_tag_keys and returns a `SyncPageCursor[BetaProjectTagKey]`. If you already hold an ID, `project_tag_keys.retrieve(project_tag_key_id)` sends GET /v1/organizations/apps/project_tag_keys/{project_tag_key_id} and gives back one `BetaProjectTagKey`. These two are the only methods the SDK reference lists for keys themselves.

2. Check or add values. Values are nested under a key, so both value methods begin with `project_tag_key_id`. Listing uses GET and creating uses POST, each on /v1/organizations/apps/project_tag_keys/{project_tag_key_id}/values.

3. Read or change a project's tags. These calls identify the project by `claude_project_id` and use /v1/organizations/apps/projects/{claude_project_id}/tags, with GET for reading and POST for updating.

```python
apps = client.beta.organization.apps

def look_up(project_tag_key_id, claude_project_id):
    key = apps.project_tag_keys.retrieve(project_tag_key_id)        # BetaProjectTagKey
    values = apps.project_tag_keys.values.list(project_tag_key_id)  # SyncPageCursor[BetaProjectTagValue]
    tags = apps.projects.tags.retrieve(claude_project_id)           # BetaProjectTags
    return key, values, tags

def add_value(project_tag_key_id, params):
    return apps.project_tag_keys.values.create(project_tag_key_id, **params)  # BetaProjectTagValue

def retag(claude_project_id, params):
    return apps.projects.tags.update(claude_project_id, **params)   # BetaProjectTags
```

Reading and updating a project's tags both return `BetaProjectTags`, while creating a value returns a single `BetaProjectTagValue`.